Kwame asked Claude to "describe this passage" for each piece of his museum's catalog essays. His request neither included the full essay nor said that the answer would be indexed for search.

The Claude Cookbook contextual retrieval guide (September 13, 2024) supplies a purpose-built prompt for Contextual Embeddings, the technique of prepending a situating description to each chunk before embedding. In Python it has two templates:

```python
DOCUMENT_CONTEXT_PROMPT = """
<document>
{doc_content}
</document>
"""

CHUNK_CONTEXT_PROMPT = """
Here is the chunk we want to situate within the whole document
<chunk>
{chunk_content}
</chunk>
Please give a short succinct context to situate this chunk within the overall document for the purposes of improving search retrieval of the chunk.
Answer only with the succinct context and nothing else.
"""
```

The whole essay goes inside `<document>` tags and the passage inside `<chunk>` tags. The closing lines state the retrieval purpose and ask for the context alone, which suits Kwame because the reply is attached directly to the chunk.